"Where did the button go?" asks the administrator of a ski-resort ticketing platform. She opened a paused agent's page in the console of her self-hosted Claude Managed Agents server, and **Resume** is nowhere on it.

A missing **Resume** can mean that risk detection, the feature that reviews sessions and can pause agents, is off on that server. It is off when the server uses your own authorization service, when it is set up for several tenants or to reject calls with no workspace, or when `risk_detection.serve` is `false`. An older release, unapplied database migrations, missing database privileges, or a proxy that doesn't pass `/cma-server/console/features` with the caller's `Authorization` header can also keep it out of the console. She should search the server log before restarting. On Docker Compose:

```
docker compose logs migrate cma-server
```